# Worked example: reading a `desktop_local_policy_check_failed` event

An administrator has set `otlpEndpoint` in the Claude Desktop configuration and has not set `otlpDesktopLogLevel` to `off`. Under those two conditions, the collector receives `desktop_local_policy_check_failed` when Claude Code managed settings on a device replace the organization's Claude Desktop policy and a limit from that policy is missing. The event arrives under the `service.name` value `claude-desktop`.

One morning an event shows `tab` as `cowork` and `why` as `sent_rules`, along with a `session_id`. The administrator reads the three attributes in order.

* **`tab`** identifies the session type. The value `cowork` stands for a session in the Claude tab, and `code` would have meant a Code session.
* **`why`** gives one word for the first kind of limit that is missing. Here `sent_rules` points to permission rules. The value `sent_sandbox` would point to the sandbox settings, and `settings_unanswered` would mean that Claude Code didn't say which settings it applies. Because the word covers only the first kind, other kinds of limit may be missing too. This attribute requires Claude Desktop 19.28495.1 or later.
* **`session_id`** is Claude Desktop's ID for the session that got the answer from Claude Code.

The next question is which computer is affected, and the event doesn't name the device. The administrator identifies the person from the event's user attribution attributes and asks that person which device they were using.